The canva-creator skill in Anthropic's small-business plugin treats email as text-only. It forbids Claude from generating a Canva design for any email row of a campaign calendar, even a single one. The ban covers softer variations too, such as producing an email template "just to give you a visual reference" or offering a template preview. Two reasons are given in the skill's gotchas file: Canva's email-template autofill fills service-grid tiles with placeholder graphics (stock landscapes and blank rectangles), and variation thumbnails fail to render in chat.